The on-call rotation at an interactive-fiction publisher's tooling vendor wants a page whenever a client's Claude traffic is flagged for possible misuse. The vendor runs on Amazon Bedrock with Enterprise Frontier Safeguards (EFS), which keeps retained prompts and responses in customer-controlled storage. An engineer has been trying to follow the alert steps described for Claude Platform.

Those steps have a replacement on Amazon Bedrock: S3 event notifications. The reason is the delivery method. A Safety Case, raised when automated review finds possible misuse, comes only as a file, and it lands in the bucket under `review-cases/`. An S3 event notification for new files there tells the team that a Case has arrived.

Timing matters, because whoever holds the bucket should save a response within 7 calendar days of arrival. If Cases go unanswered and Anthropic can't reach the platform, that end customer might lose access to the models that EFS covers.